A model cannot see an expiry policy that appears only in an MCP server's documentation. It needs that policy when choosing to create state, because state handles (IDs such as `basket_id` that name server-held state) are designed to outlive the connection, and closing it no longer marks the end. The non-normative fix in SEP-2567, the Model Context Protocol proposal created 2026-03-11, is to write durability into the `create_*` tool's description, in wording like "returns a basket_id; baskets expire after 24h idle".